**The built-in `general-purpose` agent's system prompt**

`general-purpose` is a built-in agent in Claude Code. Until version 2.1.359 it ran with a separate system prompt of its own, which was shorter than the main one. That release, dated January 5, 2027, changed the agent to use Claude Code's main system prompt in place of the separate one.